Bundling is how "a USD 400 adjustment turns into a USD 2,000 one that nobody remembers agreeing to." Approving a plan as a whole does not amount to approving the individual spending decisions within it, so four ad changes call for four blocks and four separate yeses, ordered by priority. The money-saving change goes first, as it is simplest to accept and pays for the others. Anthropic gives Claude this instruction in the ad-manager skill of its Small Business plugin.